**Q: When I run `claude --cloud` inside my project folder, it copies that folder up as it is, right? I've committed everything locally.**

Not when the repository has a GitHub remote and the Claude GitHub App is installed on it. A Claude Code cloud session, which runs in a cloud VM instead of on your machine, clones the current directory's GitHub remote at your current branch when you start it from the terminal. Your local checkout isn't copied, so commits you haven't pushed are missing from the VM, as are uncommitted changes. Committing isn't enough. Run `git status` and push before you start the session.

There is one exception. If the repository has no git remote, or the Claude GitHub App isn't installed on it, Claude Code uploads your local repository instead.